**Q: Where's the toggle to enable project tags? I can't find it.**

No toggle exists. Tags on projects, chats, and sessions, which let you track Claude spend by your own cost codes, are available on Claude Enterprise plans and are on automatically for eligible organizations.

Your organization isn't eligible if it has any of these:

- A HIPAA configuration
- Customer-managed encryption keys (CMEK)
- Zero data retention (ZDR), including ZDR for Claude Code
- Minimal data retention
- FERPA
- Access Transparency
- Data stored outside the US

Tags are also unavailable to organizations that route Claude Desktop through their own model provider. If none of these applies, you get started by creating a tag.